Managed source precedence in Claude Code works, by default, on a first-match basis: only the first managed source that delivers a policy key is used, and the admin console is checked ahead of the others. A single policy key set in the admin console is therefore enough for Claude Code to disregard the copy delivered through MDM, and no warning appears. The exception is the group of keys that Claude Code reads from every source.